Anthropic's approval doesn't by itself give a platform's customer zero data retention (ZDR) on the Claude API. The platform still has to route that end customer's requests through its workspace with ZDR, and ZDR begins only after the move. End customers should be told about this timing by the platform. The signal to make the move is found on the end customer's retrieved user profile, where the status of `data_retention_exemption` must be `active`.